**`fromEnv()` and OpenTelemetry environment variables (Anthropic Java SDK)**

`fromEnv()` is what makes an Anthropic Java SDK client read the OpenTelemetry environment variables. A client built without it does not read them. The method is available both as a static shortcut that returns a client and as a step in the client builder chain, where further settings can follow it.

```java
// Static form
var client = AnthropicOkHttpClient.fromEnv();

// Builder form, followed by another setting
var quietClient = AnthropicOkHttpClient.builder().fromEnv().openTelemetry(false).build();
```